# Design note: what our application must operate for each Claude Platform agent pattern

We are planning three agents on the Claude API with Anthropic-provided tools. This note records where execution happens, since that determines what we build.

**Research agent (web search plus code execution).** The usual sequence is a search, then a code run, then possibly a second search when the first round reveals a gap. The code execution tool (`code_execution_20260521`) runs server-side, so we have no client-side sandbox to maintain for it.

**Coding agent (text editor plus bash).** The editor handles reading and changing files, while bash handles tests and builds. The agent cycles through inspecting, editing and testing.

```json
{
  "tools": [
    { "type": "text_editor_20250728", "name": "str_replace_based_edit_tool" },
    { "type": "bash_20250124", "name": "bash" }
  ]
}
```

These two tools are client-executed: our code performs the operations, and access to files and commands is ours to control. Whenever the agent operates on untrusted code, we will confine it to a constrained working directory and permit only commands on an allowlist.

**Browser agent (browser use tool).** The third agent fills forms, reads page content and moves between tabs, with every step inside webpages. Browser use matches that scope better than the computer use tool, which operates an entire desktop. We must supply a browser that our application controls, drive it, and return screenshots or page state to Claude.

| Agent | Our responsibility |
|---|---|
| Research | No client-side sandbox for code execution |
| Coding | Execute editor and bash calls and limit their access |
| Browser | Drive the browser and report its state |